Film-festival submissions are parsed by a Java service calling `claude-sonnet-5-5`. After each response, helper code checks that the director list isn't empty and that the premiere day looks like a date. The developer would prefer to state both rules on the class.

For structured outputs (JSON replies that follow a schema), the Claude Java SDK reads Swagger Core (OpenAPI 3) annotations from `io.swagger.v3.oas.annotations.media` for type-specific constraints:

```java
import io.swagger.v3.oas.annotations.media.ArraySchema;
import io.swagger.v3.oas.annotations.media.Schema;

static class Submission {
    public String title;

    @ArraySchema(minItems = 1)
    public List<String> directors;

    @Schema(format = "date")
    public String premiereDate;
}
```

`@ArraySchema(minItems = 1)` asks for at least one director, and `@Schema(format = "date")` sets the date format on the string. Jackson annotations can sit on the same class; if Jackson and Swagger both set one schema field, Jackson's value is used. Local validation rejects unsupported constraint keywords but doesn't examine values, so an unsupported format can still fail at the API.